**How to set up the Lens Studio extension for Claude**

The Lens Studio extension in the Claude marketplace connects to a running copy of Lens Studio, the application in which Lenses for Snapchat and Spectacles are made. The order of the setup steps matters.

1. Launch Lens Studio first, and confirm that it is version 5.15 or later. The marketplace listing marks this step as important, because a proper connection requires an active Lens Studio session.
2. Install the extension only after Lens Studio is running.
3. Keep Lens Studio open when you use the extension.
4. Accept the authentication permission prompt that appears the first time you use it. This is a one-time step, and you will not need to repeat it in subsequent sessions.

Once the extension is connected, you work with it in natural language. According to the listing, you can ask it to search libraries for packages, music, and assets and to install them, and you can have it query Lens Studio's knowledge base when you want help or best practices.

Three tools are named on the listing: Set Lens Studio Property, Install Lens Studio Package, and Generate Texture.